Before starting an MCP (Model Context Protocol) server in Rust, check whether the installed toolchain is recent enough. The floor comes from the SDK itself: the `rmcp` crate declares a minimum Rust version, and that version is 1.88. Anything from 1.88 upward meets the requirement, and an older toolchain does not. Cargo is also on the list of system requirements, and installing Rust provides it.